**I've got a gene expression dataset from our lab and I'm new to using Claude for science. If I hand it over, what can Claude actually do with it?**

Share the genomic data with Claude and describe what you want to explore. From there, Claude can do three kinds of work. It can analyze differential expression patterns, meaning the differences in gene expression between your groups or conditions. It can create visualizations of those patterns. It can also search scientific databases so that your findings are placed in context. Database access comes from connectors, which link Claude to research databases. Your description counts as part of the input, so say which question interests you when you share the files.